Calls from a restaurant-supply ordering agent to its inventory MCP server are failing to authenticate, although the server is declared and a credential sits in the session's vault. The developer has been adding and removing the trailing slash with no effect.

The slash isn't the problem. In Claude Managed Agents (beta), the credential's `mcp_server_url` must refer to the same server as the agent's `mcp_servers[].url`, and both are normalized before comparison: scheme and host are lowercased, and default ports and trailing slashes are stripped. What still breaks a match is a different path, subdomain or non-default port.

Suppose the agent declares `https://stock.example.com/mcp/`. A credential for `https://Stock.example.com/mcp` matches. One for `https://api.example.com/mcp/`, `https://stock.example.com/v2/mcp/` or `https://stock.example.com:8443/mcp/` does not. Compare those three parts of the two URLs and correct whichever one is wrong.